**Q: During a security incident I signed a member out with the Claude Enterprise Admin API, yet an Admin API key they created still works. Bug?**

That's expected behavior. The beta request `POST /v1/organizations/users/{user_id}/sign_out` doesn't end API keys, and that includes any Admin API keys the person created.

To stop an Enterprise Admin API key, you delete it:

1. In claude.ai, open **API** under **Organization settings** (`https://claude.ai/admin-settings/api-access`) and delete the key in the **Keys** section.
2. If the key isn't listed on that page, delete it on the API keys page of admin.claude.com (`https://admin.claude.com/api-keys`).